Claude.ai, Anthropic's free web interface, is the recommended starting point for debugging in the article "Fix software bugs faster with Claude" (October 28, 2025). Anthropic advises using it for a first-pass analysis of error patterns and for generating investigation hypotheses before committing to time-intensive debugging approaches. Among the common questions the article lists are "Here's a test failure from CI. What could be causing it?" and "Why might this Redux selector return undefined sometimes?"